QuickDesign's MCP server, the Remote HTTP endpoint at `https://app.quickdesign.io/api/mcp`, is not limited to Claude clients. The quickdesign skill's MCP reference states that it also works from ChatGPT, and it notes that most MCP-aware clients support OAuth, the login-and-consent flow that the server uses. The reference treats the question "Can I do this from ChatGPT?" as a cue for Claude to suggest the MCP path.